One-hour prompt caching on the Claude API, an extra-cost option requested with `"ttl": "1h"` in `cache_control`, has several typical uses. It suits an agentic side-agent that takes longer than 5 minutes. It suits a long stored chat conversation in which the user might not respond within the next 5 minutes. It also suits work where latency is important and follow-up prompts might be sent after more than 5 minutes. In each case the gap between requests can outlast the default 5-minute cache.